Gareth inherited a Linux VM from a departed colleague and hopes to upgrade the proxy on it without rebuilding anything.

For Claude Code's self-hosted Agent Proxy, that is an in-place update, which keeps the proxy's account, key path, settings, and certificate authorities (CAs). It is allowed only when all of these hold:

- Nothing but root and the proxy's account can change the proxy's program, settings, and request hooks.
- The account is non-root, serves the proxy alone, and has no `sudo` or group that gives root. That includes groups gained through `Group=` or `SupplementaryGroups=` in the unit, the proxy's systemd service file.
- The unit and its drop-ins run nothing as root. Gareth should look for `PermissionsStartOnly` and for an `Exec` prefix containing `+` or `!`.

If any condition fails, he sets up a new proxy on a machine of its own.